Some Claude Enterprise organizations tell members about spend limit approvals through their own system, which makes Anthropic's default email a duplicate. A Python script can grant the higher limit and skip that email in the same Spend Limits API call, provided its Enterprise Admin API key has `write:spend_limits`; Claude Console organizations cannot use this API. The script passes the request ID, the new limit (here `"75000"` cents, or $750.00), and `suppress_notification=True` to the SDK's `increase_requests.approve` method:

```python
import anthropic

client = anthropic.Anthropic()
approved = client.beta.organization.spend_limits.increase_requests.approve(
    "slir_01AbCdEfGhIjKlMnOpQrSt",
    amount="75000",
    suppress_notification=True,
)
print(f"id: {approved.id}")
```